Getting started with Claude Cowork and Claude Code session data depends on one condition: whether the organization has already turned on Claude's Compliance API. If it has, its team queries the new session endpoints directly. If it has not, the Compliance API documentation explains how to enable it. The coverage comes included, needs no separate integration, and uses the credential the organization already holds, its Compliance Access Key.